An internal dashboard at a video-game community platform shows which players Anthropic has limited or cut off. Its parser throws an exception on any label it hasn't seen before, and the developer wonders what to fall back to.

Those labels come from the enforcement fields on Claude Platform user profiles, the per-customer records with `uprof_` IDs. `enforcement_status` summarizes open restrictions and bans, and `enforcement_actions` lists them. Anthropic can add values to these fields, so code needs defaults for unfamiliar ones:

| Field | Treat an unrecognized value as |
| --- | --- |
| `enforcement_status` | `restricted` |
| `enforcement_actions[].type` | `restriction` |
| `enforcement_actions[].reason` | `unspecified` |
| `enforcement_actions[].action` | `null` |

With these fallbacks, a player whose status is new to the parser appears on the dashboard as restricted, and an unfamiliar reason appears as unspecified, with no crash.